**Decision Guide: Which Questrade Tools Match What You Want to Do in Claude**

The Questrade plugin in the Claude marketplace links Claude to a Questrade brokerage account for three stated purposes: checking your portfolio, getting real-time market data, and exploring trades. It works through the Questrade MCP server, whose tools are named operations available to Claude. The names below are sorted by the subject that each one mentions.

**If your question is about your own accounts or holdings,** the matching names are `list_accounts`, `get_portfolio` and `get_positions`. For balances, the server has `get_balances`, `get_balance_sheet` and `get_balance_sheet_account`. For activity and past orders, it has `get_account_activities` and `get_order_history`.

**If you need market data,** start with `get_quotes` and `get_historical_data`. When the subject is options, the relevant names are `get_option_chain` and `get_option_expiries`.

**If you are exploring a trade,** three tools have "instruction" in their names. The server offers `create_order_instruction` and `create_option_instruction`, along with `get_instruction`.

**If you keep watchlists,** the tools are `create_watchlist`, `edit_watchlist` and `get_watchlist`.

**If you work with custom indexes,** a parallel set exists: `create_custom_index`, `edit_custom_index` and `get_custom_index`.

**If you work with flows,** Questrade's server lists `create_flow`, `get_flow` and `get_flow_history`.

Options appear in two of these groups. Two market data tools, `get_option_chain` and `get_option_expiries`, and one instruction tool, `create_option_instruction`, carry the word "option", which makes three option-named tools on the Questrade MCP server.